Setting up OpenTelemetry API tracing on Claude Platform includes selecting workspaces and adding a destination for the telemetry. The adding step can happen in the Console, and it can equally be done through the Admin API for those who automate their organization management. The thing created by either route is called a telemetry destination.